Claude in Amazon Bedrock is how the K-12 company Panorama handles student data security. John Kennedy, formerly founder and CEO of Mesa (acquired by Panorama in 2023), said: "Using Claude in Amazon Bedrock addresses data security concerns completely, ensuring we fulfill our obligation to protect sensitive student information while still delivering powerful AI capabilities." Anthropic's case study adds that Amazon Bedrock's secure and private infrastructure, combined with Claude's security features, creates an environment where Panorama can analyze student data while complying with district privacy requirements and regulations.